**The first content block may be prose, not a command**

Code that grabs the first item of `content` from a Claude Messages API response and treats it as a shell command can pick up a sentence instead, because Claude may write a `text` block ahead of its request. The signal that a command is waiting is `stop_reason: "tool_use"`. The request itself is the block shaped like this:

```json
{
  "type": "tool_use",
  "id": "toolu_01A09q90qw90lq917835lq9",
  "name": "bash",
  "input": {"command": "ls *.py"}
}
```

That block is a call to the bash tool, and the string to execute is its `input.command`.